Someone reading web pages through the Lyrenth plugin for Claude may want to know how many credits are left and when the reset comes. The plugin can report credits remaining and the reset date, along with credits already used and the plan tier the user is on. All four figures come from a single tool, named `check_usage`.